**How do I look up which file a Claude citation refers to in a long conversation?**

*Users attach files at different points in a chat, and I need a reliable map from citation to file.*

Use `document_index` against one flat list. The Claude API numbers documents from 0 over all document content blocks in the request, and the count carries on from message to message with no reset. With three files in the opening message and two in a later one, the later pair have indices 3 and 4. In Python, collect them from the `messages` you sent:

```python
documents = [
    block
    for message in messages
    if isinstance(message["content"], list)
    for block in message["content"]
    if block["type"] == "document"
]
cited_document = documents[citation["document_index"]]
```

Here `citation` is one citation object as a dictionary.